# Lasting approvals for built-in tools

A lasting approval for a built-in tool, in a scheduled task in Claude Desktop on third-party (3P), is an approval that carries over from one scheduled run to the next. It can cover a shell command, a file path, or a website, and it has no time limit. Sites on the private network are a special case, because the built-in browser has separate rules for them.